The token-generator libraries for Claude Platform on AWS are published by AWS and create short-term API keys. They exist for three languages, each in its own GitHub repository:

- JavaScript: `aws/token-generator-for-aws-external-anthropic-js`
- Python: `aws/token-generator-for-aws-external-anthropic-python`
- Java: `aws/token-generator-for-aws-external-anthropic-java`

Each library reads your AWS credentials through the standard provider chain and returns a time-limited token. Requests carry the token in the header `Authorization: Bearer <token>`. The repository READMEs cover installation and the full configuration options.